A critical flaw on an internet-facing system should be fixed within 24 hours after its patch comes out, and other exploited or reachable vulnerabilities should be handled within days. Sometimes a team can reach that goal without a patch, because adjusting configuration or security posture may be enough to mitigate the vulnerability. These are Anthropic's recommendations, written by Cybersecurity Lead Michael Moore in the December 18, 2026 article "Seven security projects for defenders to start now."